On a cruise line's shoreside network, outbound connections are blocked unless they go through the corporate proxy. An engineer working on the onboard entertainment portal sets `HTTPS_PROXY`, the variable that names such a proxy, and expects agents to reach the code host through it. The repository doesn't show up.

Git traffic in self-hosted Claude Managed Agents doesn't use `HTTPS_PROXY`. The self-hosted server, which relays Git traffic for every session, opens its connection directly to the Git host. Changing the proxy value has no effect on that path.

The fix belongs to the network team: they must allow a direct connection from the self-hosted server to the Git host. The host also has to be listed in `git.allowed_hostnames` in the settings file, because sessions can use only allowed hosts.